Reviewing a deployment, Kwame asks a simple question: if one conversation with the team's agent goes badly wrong, what else does it touch? The agent uses the Claude Agent SDK in Python and runs on Modal, and he had assumed every conversation was separated from the rest.

On Modal they share a container. In the Claude Cookbook's "Hosting your agent" notebook, tier 1b (Docker running the HTTP server) and tier 2 (Modal) follow the single-container pattern, pattern 4 among the Agent SDK's hosting patterns, in which many sessions are multiplexed into one container. One container is one blast radius, meaning the area that a failure can affect.

When sharing stops being acceptable, Kwame moves to tier 3, Kubernetes. Its pod-per-session routing (gateway to Redis to pod) gives each conversation its own blast radius, with the same agent image and HTTP interface.